**When a dependency install hook fails in a Claude Code cloud session**

Installing packages means downloading them from a registry, so a hook that installs dependencies at the start of a Claude Code cloud session needs network access. SessionStart hooks, which run after Claude Code launches, behave the same in the cloud as locally apart from a few caveats, and this is one of them. If such a hook fails in the cloud, look at the environment's network setting: the **None** level causes install hooks to fail.